**Customers sometimes send us a drawing that's just a picture, with no dimension text in it. What is Claude told to do with that during inquiry intake in Claude for Manufacturing?**

The `customer-inquiry-intake` skill in Anthropic's Claude for Manufacturing plugin works from the rule "Drawings are read, never inferred from." When a drawing is an image with no dimensional text, the skill tells Claude to do two things: extract what is visible, and mark the line for human review. The affected line of the inquiry therefore goes to a person with whatever could be seen on the image, and Claude is not to fill the gaps with inferred values. The review flag shows the estimator which line still needs someone to look at the drawing.